**Where should Legal, Finance and Sales start with Claude Cowork, and what do we track?**

Anthropic's guide "Deploying Claude across your organization" pairs a first use case with success measures for each. Legal should begin with NDA review and redline against the team's playbook, tracking review turnaround time and queue depth. For Finance, the suggestion is variance analysis with root-cause commentary, measured by time from close to narrative and by analyst hours per cycle. Sales starts with pre-call research and brief generation, and the measures there are prep time per call and rep-reported confidence. Each is meant as one real deliverable produced against the team's actual files and systems.